**Q: For every webhook integration I've built, I tunnel to localhost during development and deploy later. Same workflow for Claude's Inference hooks?**

That habit won't carry over. Inference hooks, the Claude Enterprise feature that asks your AI security server for an allow or deny verdict before Claude processes a checked item, don't support reverse-tunnel hosts. Anthropic's network policy blocks ngrok and similar tunnel services, and testing is no exception, so don't test through a tunnel.

Deploy the server before you test it. Put it on a domain you control, at an `https://` URL on port 443, on a publicly routable host that answers without redirects. Entering `localhost` directly fails as well: **Test connection** in claude.ai reports it as "Private or internal IP".